**Sharing and locking Terraform state for Claude Gateway**

Teams that manage Claude Gateway on Cloud Run together need Terraform state that everyone shares, that is locked, and that stays out of git, since the state holds secrets and must never be committed. The module's README in anthropics/claude-code recommends a remote backend for this purpose. The sample configuration stores state under the prefix `claude-gateway/cloudrun` in a bucket the team names, and it goes in `backend.tf`:

```hcl
terraform {
  backend "gcs" {
    bucket = "<your-tf-state-bucket>"
    prefix = "claude-gateway/cloudrun"
  }
}
```